**Read by type, return whole, only append**

These three phrases name the habits required in the loop of any Claude API agent that uses thinking.

1. **Read blocks by type.** A response may hold `thinking`, `text` and `tool_use` blocks, and thinking can be absent.
2. **Send each response back whole.** The full `response.content` goes into `messages`; thinking blocks that were edited or rebuilt cause a 400 error.
3. **Only add to the history.** Preserved thinking ties each thinking block to the content before it.